A participant with a major protocol deviation may be left out of the per-protocol (PP) analysis population, so deviations can affect a trial's analysis. To keep them in check, a study investigates the cause of each one, takes corrective action so it does not recur, acts preventively on potential deviations before they happen, and follows deviation rates over time to spot systemic issues. Root cause analysis and the steps that follow it form the deviation management approach of the clinical-trial-protocol skill in Anthropic's life-sciences repository.